**Q: I already have a patent claim chart and want it stress-tested. What does /claim-chart do with it?**

Use the review sub-mode, `--review`, of the `/claim-chart` skill in Anthropic's claude-for-legal repository. Step 7, called Audit, tells Claude to put five questions to each row. Is the mapping supported? Is the pin cite accurate? Is the element fully accounted for? What is the strongest counter? What is the rebuttal opportunity? The output has two parts. Each row receives one of three verdicts, `supported`, `weak` or `unsupported`, and the audit also reports the chart's vulnerabilities.